A command sent by a participant in one Zoom Video SDK session cannot reach a receiver who has joined a different session, because both ends have to share a session. The Zoom plugin's video-sdk/linux skill, a partner-built guide to the Zoom Video SDK for Linux in `anthropics/knowledge-work-plugins`, lists this limit among its key learnings under the heading "Command Channel is Session-Scoped".